Over 380,000 users in 190 countries is the reach that one personal finance software maker claims for itself in its Claude marketplace listing. The same self-description calls the product a leader in its field, names its audience as "Household CFOs", and highlights forecasting, multi-currency support and flexible budgeting tools. The company making these claims is PocketSmith, on the page for its PocketSmith Complete Access connector.